**The `manifests/` directory in the claude-cookbooks Kubernetes example**

`manifests/` contains the five Kubernetes YAML files of the Claude Agent SDK hosting example in Anthropic's claude-cookbooks repository: `namespace.yaml`, `redis.yaml`, `egress-proxy.yaml`, `gateway.yaml` and `network-policy.yaml`. Of these, `gateway.yaml` defines four things for the gateway: its ServiceAccount (SA), its role-based access control (RBAC), its Deployment and its Service.

```
└── manifests/
    ├── namespace.yaml
    ├── redis.yaml
    ├── egress-proxy.yaml
    ├── gateway.yaml           # SA + RBAC + Deployment + Service
    └── network-policy.yaml
```